**How to check a policy-starter draft when it arrives**

These steps are for someone who receives an AI usage policy drafted with the policy-starter skill, from the ai-governance-legal plugin in Anthropic's claude-for-legal repository.

**1. Read the header.** The skill specifies this template:

```
DRAFT FOR INTERNAL LEGAL REVIEW — NOT FOR DISTRIBUTION
Prepared for: [firm / company name from practice profile]
Date: [today's date]
Prepared by: ai-governance-legal policy-starter skill, adapted from published model policies
Not for adoption, distribution, posting, or reliance until reviewed, adapted, and approved by [attorney / GC / managing partner / executive committee per the governance team section of the practice profile].
```

The approver named in the last line comes from the practice profile, the configuration file describing the team.

**2. Look for the non-lawyer line.** If the Role under `## Who's using this` in the profile is Non-lawyer, an extra line follows the header. It tells anyone who is not a licensed attorney, solicitor, barrister or other authorised legal professional in their jurisdiction to take the draft to their attorney contact before using any of it, and it ends: "This is a starting draft for their review, not a policy you can adopt."

**3. Inspect the Sources block.** It sits at the top of the output and should give, for each source used, the name, URL, date accessed and what the draft took from it.

**4. Check the reviewer note for a search failure.** Where no web search could be run, the note is to say: "Could not run web search — draft sourced from training knowledge alone, verify against current versions of the cited sources before adopting."

**5. Work through the `[review]` flags.** The skill puts one on every choice point. It presents options, and the user makes each decision.